During a migration audit, a diff of two consecutive Claude API requests may show the same three tools listed in a new sequence, perhaps because someone alphabetized them. That difference is not a finding. When the API verifies a replayed thinking block, it confirms that what came before the block matches what its `signature` recorded, and for tools it treats the list as a set keyed by name. Unchanged definitions in a different order therefore pass the preserved-thinking prefix check on the `tools` array.